**The `claudeMd` key in Claude Code server-managed settings**

`claudeMd` delivers a managed CLAUDE.md through server-managed settings, the central configuration for Claude for Teams and Claude for Enterprise organizations. Its value is instruction text for Claude and not a command that Claude Code runs, so the security approval dialog does not ask users to approve it. Permission checks still apply to whichever tools Claude uses while it follows those instructions. Versions of Claude Code before v2.1.260 did require approval for a `claudeMd` value.